Part 2 of `cold-start-interview`, the setup skill of Anthropic's product-legal plugin in the claude-for-legal repository, includes a group of questions headed "How do launches get to you?" Claude is told to ask three things. First is the launch tracker: Jira, Linear, Asana or a spreadsheet. Second is whether product managers (PMs) know to loop counsel in, or whether counsel finds out from the launch calendar. Third is how much lead time counsel usually gets and whether it is enough.